Seeing how a website appears in Google results and in AI answers, deciding what to write or repair, and measuring what changed are the abilities that Claude gains through the Rampify plugin, by Rampify's own account in the Claude marketplace. The setup step it describes is brief: "Connect your site once." After that one connection, Claude can do this viewing, planning and measuring for the site.